**Does the Claude migration skill break Amazon Bedrock model IDs?**

*Our model IDs start with `anthropic.` because we go through Bedrock. I've had scripts clobber that before, and I don't want first-party-only features added to our code either.*

Both concerns are covered by cloud platform detection. `/claude-api migrate`, the subcommand of the `claude-api` skill in Claude Code that updates code for a newer Claude model, identifies which cloud platform the code targets. It keeps platform-specific model ID formats intact, so the `anthropic.` prefix on Amazon Bedrock stays. When a change concerns a feature that is unavailable on partner-operated platforms, the skill skips that change.